The Product Tracking Skills plugin in the Claude plugin marketplace arranges its slash-command skills as a structured lifecycle. The first six run in this order:

```
/product-tracking-business-case
/product-tracking-model-product
/product-tracking-audit-current-tracking
/product-tracking-design-tracking-plan
/product-tracking-generate-implementation-guide
/product-tracking-implement-tracking
```

A seventh skill, `/product-tracking-instrument-new-feature`, comes later and is used as the product evolves after the initial instrumentation.